**Status of SEP-3415**

SEP-3415, created 2026-10-05, is the proposal that defined the Events extension for the Model Context Protocol (MCP), and its status is Final. At that status it is preserved as a historical record of the design as it was accepted. Protocol changes made after finalization do not appear in it. For authoritative requirements, implementers should consult the current MCP specification together with its changelog.